Hours into a long debugging session, a game developer's agent is still carrying logs from tool calls made at the very start. Those outputs no longer matter, and he wants a way to clear them out.

The feature Anthropic describes for this is context editing. Its April 2026 article on agent harness design presents it as a way to selectively remove context that has become stale or irrelevant, giving old tool results and thinking blocks as examples.

The article calls context editing the inverse of skills. With skills, a short description of each one is pre-loaded and Claude reads the full skill when a task calls for it, which gives Claude the freedom to assemble its own context window. Skills bring relevant material in, and context editing takes outdated material out. The developer's early logs are old tool results, so they fall under context editing.